# How to add a query dataset to an existing scANVI model with scArches

The scvi-tools skill in the bio-research plugin, part of Anthropic's knowledge-work-plugins GitHub repository, includes a label transfer reference. Label transfer, also called reference mapping, predicts cell types in unannotated query data from a model trained on annotated reference data. The third workflow option in that reference is scArches, which extends an existing scANVI reference model with query data for incremental updates and avoids retraining from scratch.

**1. Load and freeze the reference model.** The reference labels the freezing call the "surgery" step, which prepares the model for query integration.

```python
scanvi_ref = scvi.model.SCANVI.load("reference_model/")
scanvi_ref.freeze_layers()
```

**2. Map the query.**

```python
scvi.model.SCANVI.prepare_query_anndata(adata_query, scanvi_ref)
scanvi_query = scvi.model.SCANVI.load_query_data(adata_query, scanvi_ref)
```

**3. Train only the query-specific parameters.**

```python
scanvi_query.train(
    max_epochs=200,
    plan_kwargs={"weight_decay": 0.0}
)
```

**4. Combine both datasets.** Each AnnData object gets a `dataset` tag and the latent representation produced by its own model, and the two objects are then concatenated.

```python
adata_ref.obs["dataset"] = "reference"
adata_query.obs["dataset"] = "query"

adata_ref.obsm["X_scANVI"] = scanvi_ref.get_latent_representation()
adata_query.obsm["X_scANVI"] = scanvi_query.get_latent_representation()

adata_combined = sc.concat([adata_ref, adata_query])
```

**5. Draw a joint UMAP.** Neighbors are computed on the scANVI latent representation, and the plot is laid out in two columns, colored by dataset, reference cell type and predicted cell type.

```python
sc.pp.neighbors(adata_combined, use_rep="X_scANVI")
sc.tl.umap(adata_combined)
sc.pl.umap(
    adata_combined,
    color=["dataset", "cell_type", "predicted_cell_type"],
    ncols=2
)
```

In these snippets `sc` is scanpy, imported with `import scanpy as sc`, and `scvi` is imported with `import scvi`.